Claude Cowork, the product in which Claude executes multi-step knowledge work on a user's behalf, is available on all paid Claude plans: Pro, Max, Ultra, Team, and Enterprise. Besides a paid subscription, it requires an active internet connection, and that connection has to be there throughout the session, not just when the task is started.